# Decision guide: which interface handles which task in the Zoom Video SDK for Windows

When adding management and settings features to a Windows app, the first question is which object owns the action. These answers come from the Windows API reference in the Zoom plugin, a partner-built plugin in the knowledge-work-plugins repository.

**Is the action about a participant's role or presence?** Use `IZoomVideoSDKUserHelper`, obtained from the SDK's `getUserHelper()`. It performs admin actions on users, and every method returns `bool`.
- To kick someone from the session, call `removeUser(user)`.
- To hand over the host role, call `makeHost(user)`.
- To promote someone to manager, call `makeManager(user)`, and to demote them, call `revokeManager(user)`.
- To rename someone, call `changeName(user, name)`.

**Is the action about messages?** Use `IZoomVideoSDKChatHelper`, obtained from `getChatHelper()`.
- An announcement for the whole session goes through `sendChatToAll(message)`.
- A private note to one person goes through `sendChatToUser(user, message)`.
- Whether a message may be deleted is answered by `canChatMessageBeDeleted(msgId)`, which returns `bool`.
- The deletion itself is `deleteChatMessage(msgId)`.

**Is the task describing a virtual background?** Read an `IVirtualBackgroundItem`. Its `getImageName()` and `getImageFilePath()` both return `const zchar_t*`. Its `getType()` returns a `ZoomVideoSDKVirtualBackgroundDataType`, and `isSelected()` returns a `bool` indicating whether that item is selected.